**The 1.1x rate for Claude Enterprise usage**

A multiplier of 1.1x on standard API rates applies to some Claude Enterprise usage. The models it covers are Claude Opus 4.6, Claude Sonnet 4.6, and later ones. Organizations are billed at this rate for as long as they have inference restricted to US servers, which is done through the setting named US-only inference.